**Experienced with compaction, new to doing it async. Do the turns that land mid-summary have any special status for thinking?**

They count as kept turns. In background compaction (beta) on the Messages API, messages appended while the summary is being written aren't covered by that summary; they stay in the history after the compaction block once you swap it in. That matters if your application sends thinking blocks back on a model with preserved thinking. In that case the thinking inside those kept turns is valid only for as long as the conditions for kept thinking hold. Timing matters as well: send the swapped history on the first request after the block arrives, so that thinking produced while the summary was being written stays valid.